Not every error from the Anthropic TypeScript SDK starts at the network or the Claude API. The SDK can fail by itself; one case is a non-streaming Messages request with `max_tokens` above 21,333 and no `timeout` set, which it declines to send as a long request. A `catch` block that only tests for `APIError`, the class whose subclasses cover failed connections and 4xx or 5xx responses, will not recognize such an error. What gets thrown is `AnthropicError`, the class that `APIError` inherits from.